A brewery's infrastructure lead wants to revoke Anthropic's permissions on an Amazon S3 bucket, provisioned with Terraform for a batch-logging assistant, without touching the stored files.

The Terraform file for customer-owned storage under Enterprise Frontier Safeguards (EFS, in beta on Claude Platform) carries a removal command in its header, which removes only the roles and their policies. Once the bucket is detached and its External Storage (Anthropic's record of the bucket) is deleted, the lead proceeds like this:

1. Go to the folder that holds the bucket's Terraform file.
2. Run the header's removal command with the region and values used at setup.
3. Expect warnings about `-target`.
4. Confirm that each resource in the plan is an `aws_iam_role` or an `aws_iam_role_policy`.
5. Type `yes`.

Any later apply creates the roles again, which matters if a pipeline applies this folder automatically.